The merchant portal in the ACME Mobile telecom example, part of Anthropic's anthropics/commerce-agents repository, is the web app for the carrier's side of the demo. It reads churn and shows the subscriber base for each plan. It also stages plan price moves, and each staged move states how many lines it touches. The moves are then applied from the preview card, the card that displays the staged change.